Commit messages for two-line diffs call for very little deliberation. A developer's Go command-line tool sends each diff to Claude Sonnet 5.6 and looks for a way to stop the model from reasoning before it replies.

No such switch works on this model. Thinking is always on for Claude Sonnet 5.6, Claude Opus 5.6 and Claude Opus 5.5. Sending `OfDisabled` in the Anthropic Go SDK's `Thinking` field returns a 400 error at every effort level, and a small fixed budget through `ThinkingConfigParamOfEnabled` gets a 400 as well.

The control that does apply is effort, which governs how deep the thinking goes. In Go it is the `Effort` setting under `OutputConfig` in the request. These three models default to `medium`, so the tool leaves `Thinking` unset and lowers `Effort` from there. On these models, lowering `Effort` fills the role of disabling thinking.